**Our nightly Message Batch mixes work for about 200 customers. How do I tag each item with its own user profile?**

Split the job by customer. With Claude's Message Batches, the user profile ID (the `uprof_` value that identifies one end customer to Anthropic) travels in the `anthropic-user-profile-id` header, and a batch's header applies to every request inside it. A mixed batch sent with one customer's ID would attribute all of the requests to that customer.

Group the nightly work by end customer, create one batch for each group, and send that customer's `uprof_` ID in the header of their batch.